**Folder restrictions and SSH sessions in Claude Desktop**

Folder restrictions are limits that an organization places on which folders sessions may use. They change how you should leave a task running in a Claude Desktop SSH session, where Claude Code runs on a remote machine. If your organization has such restrictions, keep Desktop connected to the remote machine for the length of the task. With Desktop disconnected, Claude can fail to edit or read files.